Fast mode on Claude Opus 4.7 is turned on through the API with two request fields and one header. The request sets `speed` to `"fast"` and `model` to `"claude-opus-4-7"`:

```
speed: "fast"
model: "claude-opus-4-7"
```

It also sends the `fast-mode-2026-02-01` header. Fast mode is Anthropic's research preview for much faster output at premium pricing, and when Opus 4.7 support was announced on May 12, 2026, access was by waitlist.